**Which Admin API key scope can validate a plugin marketplace repository**

An Admin API key whose scopes are only `read:org_audit` or `read:compliance_org_data` cannot check a GitHub plugin marketplace for claude.ai synchronization. The key needs `read:plugins` or `write:plugins`; either one is enough, so a read-scoped key can make the call even though it is a `POST`. This rule applies to Validate Plugin Marketplace Repository, a Plugins API endpoint available to Claude Enterprise organizations.